**I'm hitting Unicode problems in messages sent over the Zoom Video SDK command channel on Windows. Isn't that a sign that I'm going over the message rate?**

No. In the Windows command channel example of the Zoom plugin in Anthropic's knowledge-work-plugins repository, exceeding 60 messages per second produces Error 8 (Too Frequent), while Unicode issues are traced to an encoding mismatch. The recommended fix is to use `std::wstring` consistently, and that includes writing string literals as wide literals with the `L` prefix. In this call, `m_cmdChannel` is the `IZoomVideoSDKCmdChannel*` used to send custom messages and `user` is the recipient:

```cpp
m_cmdChannel->sendCommand(user, L"message");  // Wide string literal
```